**Cost Basis Stack Per Wallet (TRES Finance report)**

Cost Basis Stack Per Wallet is a TRES Finance report in the Cost Basis Reports category, with the API type `COST_BASIS_STACK_PER_ACCOUNT` and a single raw_data tab of 22 columns. It shows individual tax lots, not the current wallet balance. For that reason, the tres-report-advisor catalog in the TRES Finance plugin for Claude Code notes, its quantities may differ from the Assets UI, and this is expected. Columns include Purchase Date, Purchase Price ($), Remaining Quantity (T), Original Quantity (T), Unrealized Gain ($), Impairment ($), Fair Value ($) and Cost Basis Method; (T) denotes tokens and ($) fiat.